The **Client ID** of a Linked billing (beta) OAuth app begins with `clid_` and appears at the top of the app's page in the Claude Console, where it can be copied. It is a public value. Every request to `auth.claude.com`, Anthropic's authorization server, carries the client ID, and that includes the redirect that sends a customer to the approval page.